Suppose a calendar assistant on the Claude Messages API should search and create events and use nothing else from its Model Context Protocol (MCP) server. MCP tools are enabled by default in the beta MCP connector, so listing the two wanted tools in `configs` would not exclude the others. The default has to be switched off first, with the wanted tools switched back on by name.

```json
{
  "type": "mcp_toolset",
  "mcp_server_name": "google-calendar-mcp",
  "default_config": {"enabled": false},
  "configs": {
    "search_events": {"enabled": true},
    "create_event": {"enabled": true}
  }
}
```

An `mcp_toolset` written this way is an allowlist.